Reliability above 95% for handoffs between AI agents, along with growth from an average of 1.0 to 2.3 agents per platform, was what the Claude Platform case study called the most significant gain that Vambe saw with Claude. For co-founder Diego Chahuán, the Chilean startup's multi-agent architecture went "from a technical limitation into our main competitive advantage." The numbers are reported for Claude generally; Sonnet 3.5 and Claude Opus 4.5 are the versions mentioned in Vambe's story.